**Q: My app sends the same long instructions to Claude over and over. Is there a way to make that less wasteful?**

Yes. The Claude API has an optimization feature called prompt caching, built for the case where the same content goes to Claude repeatedly. Requests that reuse cached content come back faster and cost less, because Claude does not have to process that content from scratch again.

One condition decides whether it helps you: the repeated content has to be identical from one request to the next. Instructions that are merely similar, or that get reworded on every call, gain nothing from the cache. In many applications identical repetition happens extremely often, and a fixed block of long instructions like yours is exactly that kind of content.